Oskar, a student building his first integration for a campus debate club, learns best from working code. He wants examples of receiving Zoom events that come from Zoom itself.

The `setup-zoom-webhooks` skill in the partner-built Zoom plugin for Claude (anthropics/knowledge-work-plugins) names four official Zoom webhook sample repositories on GitHub. `zoom/webhook-sample` is the Node.js sample. `zoom/webhook-to-postgres` is the PostgreSQL one. `zoom/Go-Webhooks` is listed as Go/Fiber, and `zoom/zoom-webhook-verification-headers` is listed as header auth. Since Oskar writes JavaScript, he can start at https://github.com/zoom/webhook-sample and look at https://github.com/zoom/webhook-to-postgres if his club's app uses PostgreSQL. The skill keeps these four under "Official (by Zoom)", separate from its community repositories and from the multi-language samples by tanchunsiong.